# The code that runs after the response: Claude Opus 5.6 migration hazards

Getting a request accepted is only part of a move to Claude Opus 5.6. A valid Messages API call in Python can be short, with no `thinking`, `tool_choice`, sampling parameters or prefilled assistant turn. The loop that follows it matters as much:

```python
response = client.messages.create(
    model="claude-opus-5-6",
    max_tokens=4096,
    messages=[{"role": "user", "content": "Compare these two database schemas: ..."}],
    output_config={"effort": "medium"},
)

for block in response.content:
    if block.type == "text":
        print(block.text)
```

The 4096 figure is a low output limit and should be revisited for real workloads.

**Content parsing.** Claude Opus 5.6 can return `thinking` blocks ahead of the text, which is why the loop tests `block.type` before it reads `block.text`.

**History handling.** Code that carries thinking blocks into the next request has to leave earlier turns as they were. Editing them can produce a 400 error.

**Advisor output.** With the advisor tool (beta), all advisors supported for Claude Opus 5.6 return their advice encrypted. Code moving from Claude Opus 4.8, 4.7, 4.6 or Claude Sonnet 5 that reads the advice text has to be updated.

**Computer use loops.** Claude Opus 5.6 requests declare the `computer_toolset_20260801` toolset, and an earlier tool version can return a 400 error. Swapping the declaration isn't the whole job for code from Claude Opus 5, 4.8, 4.7, 4.6, 4.5, 4.1 or Claude Sonnet 5, because the toolset also changes the agent loop.